**What tends to go wrong with Claude Code's language server plugins?**

*Before I roll out code intelligence plugins to my team, which has a large monorepo, what problems should I expect?*

Three symptoms are specific to code intelligence plugins, the Claude Code plugins that connect to a language server:

* **The server doesn't start.** The **Errors** tab of `/plugin` shows `Executable not found in $PATH`, or Claude never reports diagnostics for the language.
* **High memory use.** Memory consumption rises while the server indexes the project.
* **False positives in a monorepo.** Diagnostics flag imports as unresolved even though they aren't.

The third applies directly to your setup. For the first, the error row names the binary to install, and it must be on the `PATH` of the shell you start `claude` from.